A researcher combining RNA-seq and ATAC-seq data may need one shared latent space for both modalities, batch correction across several experiments, a way to include cells measured with RNA only or ATAC only, and estimates for whichever modality is absent. According to the scvi-tools skill in Anthropic's bio-research plugin, a single deep generative model for multiome data covers all four of these needs: MultiVI.